**Finding out which actions ran on a given day**

To audit one-click actions in the email-agent demo (anthropics/claude-agent-sdk-demos, Actions Specification v2), open the file named for that date, in the form `YYYY-MM-DD.jsonl`, under `agent/custom_scripts/.logs/actions`. Every line is a JSON object for one execution, recording its `timestamp`, `instanceId`, `templateId`, `sessionId`, complete `params`, `result`, `duration` (milliseconds) and `error`. Whatever parameters an action received are therefore saved to disk. An entry can be missing if the append failed, since such a failure merely goes to `console.error`. The lines are written by the private `logExecution()` method of the TypeScript `ActionsManager` class.